The Screen Browser plugin, listed in the Claude marketplace for recording videos of web apps, includes two components. The first is a connector named Screenbrowser, with a capital S, which connects to mcp.screenbrowser.com. The second is named screenbrowser, in lowercase, and is for recording a video of a web app with Screen Browser. Both appear under "What's included" on the plugin's listing.